**Who is accountable while two MCP release cycles overlap**

For two months, one Model Context Protocol (MCP) specification release is being stabilized while the next is being planned, and each needs an owner. Accountability for the release about to ship stays with its outgoing primary release manager until it is published. Planning for the next one is led, alongside the incoming secondary, by a person who also helps stabilize the current release. That person is the current secondary release manager, who serves as the following cycle's primary. SEP-3398, an MCP process proposal accepted 2026-10-14, sets this arrangement.